A discovery group lead receives thirty designed proteins, all with encouraging scores, and asks a simple question: how would a protein known to bind, or one known not to, have scored on the same test?

That comparison is built into Binder Gauntlet, the miniprotein binder design skill in Anthropic's anthropics/life-sciences repository. Its guide says the controls, meaning known binders and non-binders of the target, should go through the identical screen first, before the designs. Their numbers then sit beside the panel's numbers in the validation dossier, `dossier.md`.

The guide's reasoning is that if the screen cannot separate the target's known partner from a shuffled sequence, the panel's numbers tell you little. The lead can read the control scores in `controls/reference-points.md` and check the session transcript to see whether the controls ran before the candidates.